**Q: We've got both QuickBooks and Xero connected to Anthropic's small-business plugin. What happens when I ask for revenue? Does it add the two together?**

No, summing is forbidden. For two vendors connected in one category, the plugin's connector-neutrality rule tells skills to "read both, total from one." Each connector supplies whatever it uniquely holds. A figure that must come from a single place, such as a cash balance, a revenue total or an AR (accounts receivable) figure, comes from the connector that you name as the source of record for that run, and the output says which one it used. The rule bans adding the same figure across two connectors because that double-counts.